**Decision Guide: Drawing the Security Boundary in Claude Managed Agents**

Claude Managed Agents runs the harness that calls Claude (the "brain") separately from the sandbox where code executes (the "hands"). That split gives a team several independent choices about what stays where.

**Are guardrails inside one container enough for tokens?**
Anthropic's Applied AI team notes that when an agent runs wholly in one container, generated code sits beside the credentials, and a prompt injection could persuade the model to read its own environment and leak a token. Robust guardrails in that container can protect against the attack. The team's view is that removing credentials from the sandbox altogether, which the decoupled architecture permits, is much more secure.

**Where should tool tokens live?**
Use Vaults, the built-in credential feature. Tokens for MCPs, CLIs, GitHub repos, and similar tools are held in a separate vault, and a proxy fetches and decrypts them only on demand. You avoid running a secret store, sending tokens with every call, and losing track of which end user an agent acted for. Credentials receive envelope encryption before storage, and retrieval is verified with a signed request token.

**Who should execute the agent's code?**
- For simple hosting and scaling, keep the default, in which Anthropic-managed cloud containers take both orchestration and tool execution.
- For control over tool execution, choose self-hosted sandboxes, which can live inside your Virtual Private Cloud (VPC). The agent's code, filesystem, and network egress then never leave your environment.

**Do your MCP servers run on a private network?**
MCP tunnels connect Claude to Model Context Protocol servers inside that network. The two options solve different problems: self-hosted sandboxes determine where the code executes, while MCP tunnels determine how Anthropic reaches your MCP servers.